Primary Owners of a Claude Team or Enterprise organization handle data exports differently from other members. The "Export data" button does not appear in a Primary Owner's personal settings. Instead, a Primary Owner goes to Organization settings > Data and privacy and exports the data of the whole organization from there.